**I'm new to the Claude Academy part of the API and trying to sketch out a data model. I've been assuming an "enrollment" is one record per person that rolls up all of their courses. Have I got that right?**

No, the unit is narrower than that. In the Claude API's beta organization endpoints, an Academy Enrollment shows a member's progress in a single Claude Academy course. The object that represents it is `BetaAcademyEnrollment`, described as "One member's record in one Claude Academy course."

For your model, treat each enrollment as a pairing of one organization member with one course, not as a summary of everything that person has studied. These are the records that the beta endpoint `GET /v1/organizations/academy/enrollments` lists for the organization's members.